**Four uses of direct search results in the Claude Messages API**

Direct search results are `search_result` blocks (citable text with a `source` and a `title`) written into a user message instead of being returned by a tool. They suit four cases:

* content that your own search infrastructure has already fetched
* cached search results from previous queries
* content obtained from an external search service
* testing and development

The other method, returning the blocks from a custom tool, serves dynamic RAG (Retrieval-Augmented Generation) applications in which tools fetch content at runtime. Direct placement is a Messages API option; Managed Agents takes the blocks only in tool results.